Raj runs a recipe chatbot, and visitors often paste links to videos and forum threads that have nothing to do with cooking. He wants the bot to open pages found by its own searches and to leave pasted links alone.

The Claude API's web fetch tool `web_fetch_20250910`, in the beta Messages endpoint, controls this with the `user_input` key of `url_sources`. That key decides whether URLs in user messages are fetchable.

```json
{
  "type": "web_fetch_20250910",
  "name": "web_fetch",
  "url_sources": {
    "user_input": {"type": "none"},
    "server_tool_results": {"type": "all"}
  }
}
```

`user_input` accepts just two variants. With `{"type": "all"}`, all user input contributes URLs, and with `{"type": "none"}`, no user input does. The `only` and `except` variants, which filter by tool name, are available for `client_tool_results` and `server_tool_results` but not for `user_input`.